**My manager wants an estimate for "rewriting all prompts" before we adopt Claude Sonnet 5. We're on Claude Sonnet 4.6, mostly coding agents. What do I tell her?**

Tell her a full rewrite is unlikely to be necessary. Claude Sonnet 5 performs well out of the box on prompts written for Claude Sonnet 4.6, and coding and agentic tasks are particular strengths of the model, which matches your workload.

Budget time for tuning instead. Behaviors that often need attention include response length, which Claude Sonnet 5 calibrates to task complexity; the effort level, which trades intelligence against token spend and defaults to `high`; and adaptive thinking, which is on by default on Claude Sonnet 5 for requests that ran without thinking on Claude Sonnet 4.6.